**Two IDs on each response from Claude Platform on AWS. Which goes where?**

Pick by who will look the request up.

- `x-amzn-requestid` is the AWS request ID. It is the primary identifier on Claude Platform on AWS and the one indexed in CloudTrail, so use it for CloudTrail lookups.
- `request-id` is the Anthropic request ID. It is the secondary identifier on this platform, and it belongs in Anthropic support tickets.

To get the AWS value in code, go through your SDK's raw-response accessor, the feature that exposes HTTP response headers (`with_raw_response` in the Python SDK, for example). Python's `_request_id` attribute on a message gives you the Anthropic ID, so the raw-response accessor is what you add to read `x-amzn-requestid` as well.